**Worked example: sending users to a Zoom meeting from a scheduling app**

Suppose a developer is building a small scheduling app and asks Claude, with the Zoom plugin installed, for help. The app should create a Zoom meeting on the server, and each participant should then attend it. The developer's first plan is to call some Zoom API endpoint that puts the participant into the meeting.

The Zoom plugin is a partner-built Claude plugin in Anthropic's knowledge-work-plugins repository, and its guide on meeting links versus embedding addresses this plan directly. Among its common mistakes it lists expecting an API endpoint to "join a user to a meeting". The developer's first plan rests on exactly that expectation, so it needs revising.

Two questions come next. Will participants attend in the Zoom client or the Zoom web client? Does the app need embedded meeting UI of its own? In this example participants will use Zoom's clients, and the app needs no embedded UI. Those are the guide's conditions for using `join_url`, the meeting link in Zoom's REST API, so the app should send participants to the meeting with that link.

The guide also names the plugin skills for this use case and gives them an order. First is `zoom-rest-api`, whose purpose is to create meetings and understand what `join_url` is. Second is `zoom-meeting-sdk`, whose purpose is to embed meetings correctly. The scheduling app's work, creating a meeting and handing out its link, matches the purpose of the first skill. The second would become relevant if the developer later decided to embed meetings in the app.